**Payload shape for a system event, Python SDK?**

*I know how to send `user.message` to a Claude Managed Agents session. Is there a separate method for system-level context, or a `role` argument I should set?*

Neither. You use the same `events.send` method and change the event's `type` to `system.message`:

```python
client.beta.sessions.events.send(
    session.id,
    events=[
        {
            "type": "system.message",
            "content": [
                {
                    "type": "text",
                    "text": "The user's current timezone is America/New_York.",
                },
            ],
        },
    ],
)
```

The `content` list holds text items, and the server appends them to the session's system context as a `role: "system"` turn. This succeeds only if the agent's primary model supports mid-conversation system messages. If the session is idle with a `requires_action` stop reason, a standalone `system.message` like this one is rejected until pending tool events are resolved. Managed Agents is in beta.